A maximum of 100,000 batch requests fits in one Claude Message Batch whether the organization is on the Start, Build or Scale tier. The processing queue differs: it holds up to 500,000 batch requests on Scale, 300,000 on Build and 200,000 on Start. Requests per minute follow the same order, at 4,000, 2,000 and 1,000. Together, these numbers are the standard per-tier rate limits of the Message Batches API.